**Q: We have an internal web service that should handle our Claude Code hooks. Must I wrap it in a shell script that calls the service?**

A wrapper script stopped being necessary in Claude Code 2.1.63 (February 28, 2026), which added HTTP hooks. Instead of running a shell command, an HTTP hook can POST JSON to a URL and receive JSON in return.

That fits your setup directly: the service exposes a URL, accepts the JSON that Claude Code posts to it, and replies with JSON of its own. Both the request and the response are JSON, so the endpoint needs to read and write that format. Run `claude --version` on each machine to confirm that it has 2.1.63 or later, since HTTP hooks arrived in that release.